# Troubleshooting: files are missing after importing a Claude Desktop on 3P export

**Symptom:** You imported an export file into Claude Desktop on third-party (3P) on a new device, and some project content isn't there.

**Check where the project's folder was.** Files move only from a folder directly inside the **Projects** folder of your Claude files folder, which by default is `~/Claude/Projects`. Other folders used by projects, tasks, and scheduled tasks in the Claude tab don't move. Copy them yourself and choose them again, or ask your administrator to copy your data.

**Check when the project was created.** A project made in Claude Desktop 19.9903.0 or later contains only folders you chose. If none was directly inside **Projects**, no chosen folder's files moved.

**Look in the Folder row.** In Claude Desktop 20.3155.0 or later, files you added to a project yourself do move, because the app keeps them in a folder directly inside **Projects**. The new device shows that folder in the **Folder** row of the project's page and lists nothing for those files under **Files**.

**Check the size and number of folders.** A folder with more than 10,000 files and folders doesn't qualify. If you chose several folders inside **Projects** for one project, only the files of the first one moved.

**Check the kind of file.** Hidden files and symbolic links never move. Some files arrive under a different name, such as `CLAUDE.md.txt`.

**Is the missing item a live artifact?** Live artifacts are interactive pages, and no export carries them. An administrator has to copy your data to move them.